`egress.mode: gateway` in `cma-values.yaml` turns on the sandboxes' side of the `cma-egress` gateway for self-hosted Claude Managed Agents on Kubernetes. A `gateway` block under `egress` names the server's two Services, which `kubectl -n cma-server get svc` lists. A new install calls them `cma-server` and `cma-server-egress`.

```yaml
egress:
  mode: gateway
  gateway:
    serviceIP: 34.118.224.53   # the address chosen for the gateway
    serverService: cma-server
    serverEgressService: cma-server-egress
    apiServerCIDRs:
      - 203.0.113.10/32        # the cluster's API endpoint
```

The `helm upgrade` that applies these values starts the dispatcher again.